An intern on a support-tools team has just created a Pinecone index for a Claude question-answering prototype. She checks it, sees a count of zero, and messages her mentor that something broke.

Nothing broke. In the Claude Cookbook's February 2024 Python notebook "Retrieval-augmented generation using Pinecone," the index statistics are viewed right after connecting:

```python
import time

index = pc.Index(index_name)
time.sleep(1)
# view index stats
index.describe_index_stats()
```

Here `pc` is the Pinecone client and `index_name` is `"amazon-products"`. For a newly created index, the statistics should show a `total_vector_count` of 0, because no vectors have been added yet. Creating the index and filling it are separate steps: the product descriptions still have to be embedded with Voyage AI and uploaded. The zero the intern saw is the expected result at this stage.